`screenshot` and `zoom` are the only member tools of Claude's `computer_toolset_20260801` toolset whose results need an image. Other members are satisfied by brief text, for example `[{"type": "text", "text": "OK"}]`, while `cursor_position` reports its coordinates as text. A `screenshot` result with a base64 PNG in `content` looks like this:

```json
{
  "type": "tool_result",
  "tool_use_id": "toolu_01Xf5W1sD8Q9aBcJ7kLmN2pQ",
  "toolset_name": "computer",
  "content": [
    {
      "type": "image",
      "source": {
        "type": "base64",
        "media_type": "image/png",
        "data": "iVBORw0KGgo..."
      }
    }
  ]
}
```